# Missing data on a floor map

The floor schematic of `daily-production-report`, a skill in the Claude for Manufacturing plugin, is a view of figures that the report has already computed. The skill tells Claude to compute nothing new for it. Each `confirmed` machine, meaning one whose match to an asset the user approved, takes its OEE (overall equipment effectiveness), availability, performance, quality, downtime minutes and any open-outage start from the figures block. Those numbers are baked into an inline SVG built in code, whose proportions come from `canvas_aspect`.

A drawing that only reads figures needs rules for the gaps. The first gap is an absent row. Under the principle "absent is not zero", a confirmed machine with no output or downtime row is neutral grey and reads "no data". It enters no average, it is named beneath the schematic, and it is never given 0% OEE. The second gap is an incomplete row, where output exists but no scrap or no ideal cycle time was recorded. That machine is also neutral grey, but it reads "OEE N/A", keeps its availability figure, and has its reason listed.

A third kind of gap lies between the plan and the data. An asset with no drawn machine is listed with its figures under "Not on the floor plan", and a drawn machine with no asset under "On the plan, not in the data". An asset that first appears after confirmation, and is on neither list, joins "Not on the floor plan" as "new since the layout was confirmed", unplaced.

Four counted lists under the schematic account for what the drawing cannot show as an OEE colour: not on the floor plan, on the plan with no data, OEE not computable (with the reason), and mapping not confirmed.